Prompt caching and tool result clearing pull against each other: every time the Claude API clears tool results, cached prompt prefixes are invalidated and cache write costs follow. An application can insist that each clearing be large enough to be worth it. With a minimum of 10,000 tokens, for instance, a request in which only 2,000 could be removed gets no clearing from the strategy. That minimum, unset by default, is the `clear_at_least` option of `clear_tool_uses_20250919`, available under the beta header `context-management-2025-06-27`.